A maintainer of a Flutter app for remote book-club gatherings updated dependencies last week. Since then video calls work on some attempts and act strangely on others, although nobody changed the calling code.

The Zoom plugin's Video SDK Flutter preflight runbook, in the GitHub repository anthropics/knowledge-work-plugins, has an entry for this in its fast decision tree: "Inconsistent behavior after update -> wrapper/native SDK version mismatch." The wrapper is the layer that the app uses over the native SDK, and the runbook points to a mismatch between their versions as the cause to suspect.

The maintainer's first move is to compare the wrapper version with the native SDK version. For future releases, the runbook says to re-check SDK version compatibility before deployment updates, and it warns that SDK and API names can drift by version.